**Q: Does `read:compliance_user_data` just mean chat history? The name is vague.**

It reaches further than chats. On an Enterprise Admin API key, this Compliance API scope reads five kinds of records:

- chats, files, projects and artifacts
- session transcripts
- organization users
- user preferences, which are in beta
- group members

The Activity Feed has its own scope, `read:compliance_activities`. Organization-level records such as effective settings and security posture come under `read:compliance_org_data`. As with every Compliance API scope, `read:compliance_user_data` works only while the Compliance API is turned on.